Step 2 of the Zoom plugin's Meeting SDK Web Client View runbook, "Confirm Required Credentials", lists three groups of credentials. The first is the Meeting SDK app credentials, a Client ID and Secret. The second is a Meeting SDK signature/JWT generated by the backend. The third is the meeting identifiers, `meetingNumber` and password, together with a ZAK for host start flows when one is needed. The runbook is part of the Zoom plugin in Anthropic's knowledge-work-plugins repository.